**Q: I'm new to beehiiv. Can I just describe the readers I want to reach in ordinary words and have Claude group them for me?**

A: Yes, with `build-segment`, which is part of the Beehiiv plugin in the Claude plugin marketplace. You give a plain-language description of an audience, and it turns that description into a beehiiv subscriber segment, meaning a group of subscribers who fit what you described. It also reports how many readers the segment matches, so you learn the size of the audience along with getting the segment. The listing says to use it when someone wants to find, group, target or count subscribers.